**Q: Picking which engineer runs our EFS setup on Google Cloud. Who qualifies?**

Someone who holds a role on each side. Setting up a platform (a company serving Claude to its own customers) for Enterprise Frontier Safeguards (EFS, beta) on Claude models on Google Cloud (Google managed) takes both of these:

- **Owner** on the Google Cloud project
- **Organization Admin** in the Anthropic organization

Check the organization as well as the person. It has to be on the Claude Console at platform.claude.com, and it has to have been created as a company. An organization created through Google Cloud Marketplace doesn't meet the prerequisite, even if your engineer is an Organization Admin there.